`/budget-impact hiring 5 engineers` is the example user command that opens the expected communication flow of the Chief of Staff Agent in Anthropic's claude-cookbooks repository. On receiving it, the Chief of Staff expands the slash command, then delegates the financial analysis to the Task tool, which asks the Financial Analyst subagent (`FA`) to analyze the hiring impact. The Mermaid sequence diagram records these opening steps as follows:

```
User->>Chief: /budget-impact hiring 5 engineers
Chief->>Chief: Expand slash command
Chief->>Task: Delegate financial analysis
Task->>FA: Analyze hiring impact
```